Whenever a customer asks about an order, Ingrid's support prototype stalls until she looks up the status herself and pastes it into the conversation. She wants Claude to work with her own lookup code instead, and she builds on Google Cloud.

The "Tool use with Claude" module of the Claude Academy course "Claude with Google Cloud's Vertex AI" is the part to study. Following an introduction and a project overview, it covers tool functions, tool schemas, handling message blocks and sending tool results. It then moves to multi-turn conversations with tools, implementing multiple turns and using multiple tools. The last lessons cover the batch tool, tools for structured data, the text edit tool and the web search tool. Ingrid can begin with the lessons on tool functions and tool schemas for her order lookup. The module ends with the "Quiz on tool use with Claude".